A self-employed engineer likes to read the conditions attached to any tool before she starts using it. She is about to link Claude to her STAAD.Pro models and wants to know whose terms govern the link.

The link she has in mind is the OpenSTAAD MCP Server, a connector made by Bentley Systems Inc. and listed as a plugin in the Claude marketplace. It lets Claude interact with STAAD.Pro models through the OpenSTAAD API. The listing's terms line states that use of this connector is subject to the Bentley Systems Terms of Use.

She can read those terms on Bentley's website at https://www.bentley.com/legal/web-properties-terms-of-use. Once she has gone through them, she can return to the marketplace listing and select "Add to Claude."